`mcp.allowed_hostnames` is a host list that limits which token endpoints a self-hosted Claude Managed Agents server reaches. It covers two kinds: endpoints that refresh `mcp_oauth` vault credentials, and endpoints named by the OAuth authorization servers that you list for workload authorization grants. Alongside these, the server connects to those listed authorization servers themselves, to the MCP servers that you allow, and to the Git hosts that you allow for the repositories that sessions use.